**Identifying the channel behind a model or reply-mode setting**

When a Slack channel is the settings level named for a Claude Tag workspace's `model` or `reply_mode` value, the Anthropic Terraform provider identifies that channel with a String beginning `slch_`. Terraform configurations can read this value but cannot set it. The attribute is called `slack_channel_id`, and it sits inside the `slack_channel` member of both `sources.model` and `sources.reply_mode` on the `anthropic_beta_claude_tag_slack_workspace` data source. The provider is public-beta software.

```
data.anthropic_beta_claude_tag_slack_workspace.example.sources.model.slack_channel.slack_channel_id
data.anthropic_beta_claude_tag_slack_workspace.example.sources.reply_mode.slack_channel.slack_channel_id
```